**Briefing before an upgrade: Claude Sonnet 5.6 and mid-conversation system messages**

Teams moving to Claude Sonnet 5.6 should check where the feature is offered and how one placement affects answers. A mid-conversation system message adds operator instructions during a conversation. In the Messages API it is a `role: "system"` message appended to `messages` where the instruction begins to apply, and in Managed Agents it is a `system.message` event. Only select models support it. The feature is eligible for zero data retention (restrictions apply to Covered Models) and for HIPAA readiness.

**Platforms.** The Claude API and Claude Models on Google Cloud (Anthropic managed) include Claude Sonnet 5.6 in both products. It sits beside Claude Sonnet 5.5, Claude Haiku 5.5, four Opus versions (5.6, 5.5, 5, 4.8), three Fable versions (5.2, 5.1, 5) and three Mythos versions (5.2, 5.1, 5).

Amazon Bedrock does not include it. There the feature is listed for the Messages API alone, with no Managed Agents entry, on Claude Sonnet 5.5, Claude Haiku 5.5, Claude Opus 5.5, 5 and 4.8, Claude Fable 5.1 and 5, and Claude Mythos 5.1 and 5. Claude Opus 5.6, Claude Fable 5.2 and Claude Mythos 5.2 are missing as well. Amazon Bedrock (`bedrock-runtime`) is a distinct listing, and it does carry Claude Sonnet 5.6, through InvokeModel only and not Converse.

**Calculations.** Search the application for questions that request nothing but a computed result. If a system message with instructions or reference text comes immediately after such a question, Claude Sonnet 5.6 can return a wrong answer. Relocate that text into the user message itself, ahead of the question.